**Four similar names around the MCP Registry**

The Model Context Protocol (MCP) ecosystem uses four terms that differ by only a word or a capital letter. Two of them name services, and two name APIs.

Among the services, the "Official MCP Registry", also called "The MCP Registry", is the single service that lives at `https://registry.modelcontextprotocol.io`. Written with a lowercase "r", an "MCP registry" means something else: a third-party service that provides an MCP Registry API.

The API terms follow the same general-versus-specific split. An "MCP Registry API" is any API that implements the OpenAPI spec defined by the MCP Registry. That spec is kept in the `modelcontextprotocol/registry` GitHub repository at `docs/reference/api/openapi.yaml`. The "Official MCP Registry API" is one particular REST API, the one served at `https://registry.modelcontextprotocol.io`. It is a superset of the MCP Registry API, and it has its own OpenAPI spec, downloadable from `https://registry.modelcontextprotocol.io/openapi.yaml`.

| Term | Kind | Meaning |
|---|---|---|
| Official MCP Registry / The MCP Registry | Service | The one at `https://registry.modelcontextprotocol.io` |
| MCP registry | Service | A third-party provider of an MCP Registry API |
| MCP Registry API | API | Any implementation of the spec defined by the MCP Registry |
| Official MCP Registry API | API | The REST API of the official service, a superset of the MCP Registry API |

Suppose a company runs its own catalog of MCP servers and implements the spec from the GitHub repository. That catalog is an MCP registry, and what it serves is an MCP Registry API. Neither is the official one, since those two terms refer only to `https://registry.modelcontextprotocol.io`. The official service is currently in preview, so breaking changes or data resets may occur before general availability.